**Carrying search localization over from the Messages API**

A team that already localizes web search in the Messages API can reuse the same object shape in Claude Managed Agents (beta header `managed-agents-2026-04-01`). The object goes on the `web_search` config entry of the agent toolset under `user_location`. Check two things before sending it. The time zone needs a valid IANA name, such as `America/Los_Angeles`. The country needs support from the search provider; otherwise the API rejects the request with a message ending in `user_location.country: not a country the search provider supports`.